# Answering a Typosquat Alert for `httpx2` After an `anthropic` Python SDK 1.x Upgrade

A supply-chain scanner blocks a merge because a manifest gained a package called `httpx2`. Scanners and human reviewers both treat unfamiliar names as possible typosquats, meaning packages named to resemble a popular one. A short reply settles the question.

> **What it is.** `httpx2` is the HTTP library that the `anthropic` Python SDK 1.x itself depends on. It is the maintained fork of `httpx` by that library's original author. Pydantic publishes it at `github.com/pydantic/httpx2`, and its version line is 2.x.
>
> **Why our manifest lists it.** Our code now imports it directly, so we declare `httpx2>=2.0`. We import it because our custom transport is handed to the SDK, and on 1.x every `httpx` object passed to or received from the SDK has to be the `httpx2` version. That rule includes auth flows and event hooks. Our uses of `Transport`, `AsyncTransport` and `ProxiesTypes` also moved to their `httpx2` names.
>
> **What else moved.** `httpx-aiohttp` left the manifest, and `pip uninstall httpx-aiohttp` clears it from existing environments. The `anthropic` requirement now points at 1.x, written in the pin style we already use, and the lockfile was regenerated. The SDK needs Python 3.10 or later.

The second paragraph applies only to projects that import `httpx2`, since the declaration depends on that import. Putting the first paragraph into the change description as a single provenance line, before anyone asks, gives reviewers the answer up front. Anyone checking out the branch should install the new packages first, because pre-commit hooks may need them in order to run.